**MCP client**

An MCP client is the part of an application that communicates with a Model Context Protocol (MCP) server and gives the application access to what the server offers. It works as a bridge: application code sits on one side, the MCP server sits on the other, and the client exposes the server's functionality to the codebase. Because the client stands in between, the rest of the application can use server features, such as tools, without handling low-level connection details directly.